# Troubleshooting: `/terminal-setup` left the Zed keymap unchanged

**Symptom.** You run Claude Code's `/terminal-setup` command in Zed, and instead of updating `keymap.json`, the file that holds Zed's keybindings, it prints an error. The file is exactly as it was before you ran the command.

**Diagnosis.** The first line of the message identifies the cause.

| First line | What happened |
| :- | :- |
| `Couldn't read your Zed keymap, so it was left unchanged.` | Claude Code couldn't read the file. File permissions are one possible reason. |
| `Your Zed keymap isn't a readable list of keybindings, so it was left unchanged.` | The read succeeded, but the contents don't parse as an array of keybinding blocks, even allowing for `//` comments and trailing commas. |
| `Your Zed keymap is a symbolic link, so it was left unchanged.` | `keymap.json` points to another file. |
| `Couldn't back up your Zed keymap; not modifying it.` | Copying the file to a `.bak` backup beside it failed, so nothing was changed. |
| `Couldn't update your Zed keymap, so it was left unchanged.` | The merged keymap didn't verify as valid and carrying the binding, so Claude Code discarded it. A keybinding block with a duplicated key can cause this. |

**Fix.** All five messages give the path to your keymap and include the keybinding block to add yourself. Open `keymap.json` at that path and copy the block into the file's top-level array.

The `isn't a readable list of keybindings` case has its own repair: correct the syntax error, or change the file's top-level value to an array, and then run `/terminal-setup` again.